**An issuer URL that works only inside the cluster**

Some self-managed Kubernetes clusters issue JWTs under a cluster-internal issuer URL. Such a cluster can still use Claude Platform's Workload Identity Federation if you register its public keys directly, with nothing for Anthropic to fetch. The same approach suits air-gapped environments and operators who want explicit control over key rotation. In exchange, you give up automatic key refresh and must update the registered keys whenever they rotate. Setting `jwks.type` to `inline` selects this behavior.